**How do I stop people from connecting random MCP servers to Claude Code? And would servers that come with plugins slip through?**

Use the `allowedMcpServers` setting, an allowlist of the MCP servers that users can add. Any server that matches none of its entries gets blocked by Claude Code. Plugin servers are covered, and so are servers a user passes on the command line with the `--mcp-config` flag, so neither route avoids the check.

The list doesn't reach everything, though. Some servers skip the allowlist, and entries in `managedMcpServers` are one example. Also note that entries from all settings files merge by default, so to keep users from extending the list, deploy `allowedMcpServers` together with `allowManagedMcpServersOnly` in managed settings.